**The `ids[]` query parameter on the Claude Files API list endpoint**

`ids[]` lets one request to the Claude Files API list endpoint check a known set of files instead of paging through uploads. Up to 100 file IDs can be passed as `ids[]` query parameters. The pagination parameters `page` and `limit` can't be combined with it. Its response is always a single page, so the `next_page` cursor is `null`.